**Compaction, context editing and SDK spans**

Compaction, context editing and OpenTelemetry SDK spans share one status: beta on the Claude API, Claude Platform on AWS, Amazon Bedrock, Vertex AI and Microsoft Foundry. SDK spans are the traces that Claude's SDKs emit inside the application. Compaction has a model-specific caveat on Bedrock, where on-demand, background and keep-tail compaction are not listed for Claude Fable 5.2 or Claude Mythos 5.2 and should not be counted on.